A chess-coaching app shows students only Claude's written advice, so its developer rebuilds each follow-up request from what appeared on screen. Everything else in Claude's earlier replies, including the thinking blocks that hold its reasoning, gets discarded as dead weight.

On Claude models with preserved thinking, which include Claude Haiku 5.5, Claude Sonnet 5.5, Claude Opus 5.5 and Claude Fable 5.2, that shortcut is risky. Dropping the thinking blocks from assistant turns can fail the request or cost more output tokens.

The app should keep each assistant turn in full and send it back to the Claude API exactly as received, separately from whatever text it displays. If long lessons make the history too big, server-side compaction is the way to shrink it; turns kept after its summary follow their own rules about sending back or removing thinking.